**My failed Workload Identity Federation exchanges aren't appearing in the Claude Console authentication history at all. Is logging broken?**

Probably not, since some failures leave no entry. Look at the status code that `POST /v1/oauth/token` returned.

With `400 invalid_request_error`, the request was rejected before Anthropic confirmed which organization the federation rule belongs to, so nothing is written to the history. You don't need an entry in that case, because the response message names the problem directly, such as the expected format for `workspace_id`.

With `401 authentication_error` and no matching entry, the usual explanation is that Anthropic did not recognize the `federation_rule_id` you sent. Compare the `fdrl_...` value in your request, or in `ANTHROPIC_FEDERATION_RULE_ID` if the SDK builds the request, with the rule ID in the Console.